Replaying thinking blocks across accounts is a behavior change to check when moving from Claude Haiku 4.5 to Claude Haiku 5.5. It concerns exactly one workflow: saving a conversation, then sending it to the Claude API again through a different account. The `thinking` content blocks in those saved turns don't work in an account that neither produced them nor is linked to the producer. The action to take is to replay each stored conversation through the account that produced it. Code that doesn't replay conversations through a different account is unaffected.